Someone whose work spans a project management tool and a code repository does not have to disconnect one service from Claude before using the other. Both can stay connected simultaneously, provided each service is offered through a remote Model Context Protocol (MCP) server, that is, an MCP server running on the internet. The Claude feature that makes this possible is the Custom Connector, with one connector added for every remote server the user wants available.